# Design note: inline MCP servers in Claude Code agent files

An agent file can declare an MCP server inline, and that server can have a `headersHelper`, a shell command whose JSON output Claude Code merges into the request headers. The origin of the agent file decides how the helper is treated.

**Agent file in the project's `.claude/agents/` directory.** Claude Code doesn't load the server at all until you trust the project itself, so the helper never runs before then. Once it runs, it has no credential variables such as `ANTHROPIC_API_KEY`, because a repository-supplied helper is a command you didn't write. Its working directory is the session's primary working directory until Claude enters a worktree mid-session, the same as for servers from `--mcp-config` or the SDK's `mcpServers` option and `setMcpServers()` method. Teams whose sessions enter worktrees should use an absolute path in the command.

**Agent file from an `--add-dir` directory.** The server stays unloaded until you trust that directory itself, and credential variables are removed here too. The working directory differs: the file comes from outside your project, so the helper runs in your configuration directory, `~/.claude` unless `CLAUDE_CONFIG_DIR` is set.

**Agent file from `~/.claude/agents/`, from managed settings, or passed with `--agents`.** Claude Code leaves credential variables in the helper's environment.

A helper script shared by all three kinds of agent file therefore can't rely on a token in the environment or on one working directory. An absolute path in the command and a credential read from a file or credential store cover the differences.